**An old blog post told me to use `includeCoAuthoredBy` to drop the co-author line in Claude Code. Is that advice current?**

It's dated. `includeCoAuthoredBy` has been deprecated since Claude Code v2.0.62, when the `attribution` setting replaced it, and new configurations should set `attribution`.

The old Boolean is still read from any settings file. Its default, `true`, means Claude Code adds the commit trailer and the pull request attribution text. Setting it to `false` omits both, unless `attribution` sets `commit` or `pr`, in which case Claude Code ignores the old key and follows the `attribution` rules. To omit both with the newer setting:

```json
{
  "attribution": {
    "commit": "",
    "pr": ""
  }
}
```